**A clickable link for each run**

A support engineer for a documentation-generator product keeps getting reports that an agent run "did something odd." The logs hold only a bare identifier, and she wants a link that she can open to inspect the run.

Managed Agents sessions on Claude Platform have a trace at a URL built from the session ID. After `client.beta.sessions.create` (Python SDK, beta namespace) returns `session`, the application can log it:

```python
print(f"Trace: https://platform.claude.com/workspaces/default/agents/sessions/{session.id}")
```

The segment after `/workspaces/` depends on the API key. `default` is correct when the key belongs to the Default workspace. If the key is in another workspace, `default` is replaced with that workspace's ID. Her team's key lives in a separate workspace, so their log line substitutes its ID and leaves the rest of the path, `/agents/sessions/{session.id}`, as it is.